Agent system, data pipeline and plugin/extension architecture are the last three example topics in the code-map template of Anthropic's Playground plugin, a template for interactive HTML architecture diagrams. An agent system map shows prompts, tools, skills and subagents. A data pipeline map shows sources, transforms, sinks and scheduling. A plugin/extension architecture map shows core, plugins, hooks and events.